Next week a ninth-grade class will write arguments about an article. Their teacher expects several students to struggle and thinks about letting them summarize the article instead.

For writing lessons, the English language arts (ELA) reference of Anthropic's `k12-lesson-differentiation` skill tells Claude not to make that trade. The prompt and the writing purpose stay the same across the Below, At and Above tiers. What varies is structural support, which the reference lists as frames, organizers and models.

The instruction uses this very case as its example: "Do not reduce the writing purpose (e.g., do not convert an argument to a summary for below-level students)." In a version of the lesson built under this rule, the struggling students answer the same prompt and still write an argument, with frames, organizers or models to help them structure it.